Using curl and a shell loop, a developer at a camping-gear rental shop exports the list of pipelines allowed to call Claude. The first batch arrives fine, but adding a page number of 2 is a guess, and she wants the real mechanism.

She is listing Workload Identity Federation (WIF) federation rules, which tie identity providers to service accounts, through the Claude Admin API. The list endpoint pages by cursor. Each response holds a page of rules and the cursor for the next page:

```json
{
  "data": [{ "id": "fdrl_...", "name": "gha-deploy", "...": "..." }],
  "next_page": "..."
}
```

The rules are in `data`. To continue, the loop takes the `next_page` value from the response and sends it as the `page` query parameter on the following request. Each request carries the API version header and an `org:admin` OAuth token.